Setup of the Agent Battle bot server, from the anthropics/cwc-workshops repository, begins by installing Java 21 on the host and the Node dependencies in the `bot` directory. Next `server.sh` starts the Minecraft server in the background, downloading a jar of about 50 MB on its first run. `bot.js` then starts the mineflayer bot.

```bash
sudo apt-get install -y openjdk-21-jre-headless && cd bot && npm install
./server.sh &
node bot.js &
```